On a job site, an electrician snaps three photos of a breaker panel and texts them to himself in one message, hoping his Claude Code assistant can open all three and not just the first. The iMessage plugin surfaces every inbound image in a message.

This works because `chat.db`, the Messages database on his Mac, stores absolute filesystem paths for attachments. The plugin hands each image to the assistant as a local path that it can open with `Read`. The paths are named in sequence: `image_path` for the first image, `image_path_2` for the second, and so on.

Attachments going the other way are delivered differently. If the assistant answers with text and a file, the electrician receives the text first, and the outbound attachments follow as separate messages.